Wen writes a nightly script that calls Claude Code without anyone at the keyboard. She wants the script to choose its own AI model, but she worries that doing so will change what she gets when she opens Claude Code herself the next morning.

Her concern comes from the usual behavior of the `/model` command, which switches the model and saves it as the default for new sessions. Non-interactive mode, started with the `-p` flag, is different. There she passes `/model` a model argument, following the form `/model [model]`, and that choice isn't saved as her default.

Using `/model` with `-p` in this way requires Claude Code v2.1.205 or later, so Wen should confirm that the machine running the nightly script has at least that version.